The attendant presses "allow", the approval goes through, and the parking garage's barrier stays down. The developer's handler returns right after forwarding the attendant's answer to the agent.

Approval does not execute anything. Raising the barrier is a custom tool in Anthropic's Managed Agents, meaning that the client runs it. After sending `user.tool_confirmation` with `"result": "allow"`, the Python client must still call the function and post a `user.custom_tool_result` for the same `event.id`. The field name changes between the two: the confirmation uses `tool_use_id`, and the result uses `custom_tool_use_id`.

```python
client.beta.sessions.events.send(
    session.id,
    events=[{"type": "user.tool_confirmation",
             "tool_use_id": event.id, "result": "allow"}],
)
output = call_tool(event.name, event.input)  # developer-written
client.beta.sessions.events.send(
    session.id,
    events=[{"type": "user.custom_tool_result",
             "custom_tool_use_id": event.id,
             "content": [{"type": "text", "text": output}]}],
)
```

`event` is the `agent.custom_tool_use` event whose `evaluated_permission` was `"ask"`.